**Unit-Testing a Gated Tool Handler for the Go Tool Runner**

A handler for the Anthropic Go SDK's beta tool runner is an ordinary function, so its approval gate (the check that can refuse a call before any work happens) can be tested with no API traffic. Give the handler a name, keep the signature that the runner expects, and pass it as the third argument to `toolrunner.NewBetaToolFromJSONSchema`.

```go
type SendEmailInput struct {
    To string `json:"to" jsonschema:"required"`
}

// Replaced in tests.
var approved func(to string) bool
var sendEmail func(to string) error

func handleSendEmail(ctx context.Context, input SendEmailInput) (anthropic.BetaToolResultBlockParamContentUnion, error) {
    if !approved(input.To) {
        return anthropic.BetaToolResultBlockParamContentUnion{}, fmt.Errorf("denied by the user: %s", input.To)
    }
    if err := sendEmail(input.To); err != nil {
        return anthropic.BetaToolResultBlockParamContentUnion{}, err
    }
    return anthropic.BetaToolResultBlockParamContentUnion{
        OfText: &anthropic.BetaTextBlockParam{Text: "sent to " + input.To},
    }, nil
}
```

Registration then reads `toolrunner.NewBetaToolFromJSONSchema("send_email", "Send an email", handleSendEmail)`.

Four cases cover the handler:

- **Refusal.** Stub `approved` to return false. Expect an empty content union, an error reading `denied by the user: ana@example.com` for that recipient, and zero calls to the `sendEmail` stub.
- **Delivery failure.** Approve the call and make `sendEmail` fail. The handler should hand back that same error alongside an empty union.
- **Success.** Approve and let the send pass. The error is `nil`, and `OfText.Text` equals `sent to ana@example.com`.
- **Parallel calls.** Invoke `handleSendEmail` from several goroutines against the real approval function, under `go test -race`.

The last case reflects how the runner behaves in production: it executes the handlers for one turn concurrently, which means the gate has to be safe when called in parallel. An approval function that prompts on a terminal or updates shared state needs its own synchronization, such as a `sync.Mutex`, and a sequential test won't reveal a missing lock.